Claude Code is already open in Felix's terminal, where he has spent the morning on a Claude-based chess-lesson annotator. Next on his list is connecting an encryption key from the company's Google Cloud account, a job he has never done.

The feature is customer-managed encryption keys (CMEK) with Google Cloud KMS: creating a key, giving Anthropic access to it, and putting it to use in Claude. Claude Code can set it up for him. He enters this line:

```text
/claude-api help me configure a customer-managed encryption key with Google Cloud KMS
```

The prerequisites remain his to arrange. CMEK must be turned on for his organization, the Compliance API must be on, and Anthropic must have approved the organization for Access Transparency. On Claude Platform he must be an Organization Admin, and creating the key in Google Cloud takes `roles/cloudkms.admin` or equivalent.